**Q: I saw something called Adspirer Search Ads while browsing Claude plugins. What is it, and who makes it?**

Adspirer Search Ads is a Claude plugin built by Adspirer. It lets you run paid search campaigns on two ad platforms from inside Claude: Google Ads and Microsoft Advertising, the latter also known as Bing Ads. Claude reaches those platforms through Adspirer's hosted Search Ads MCP server, which is the connection the plugin relies on. The word "hosted" matters here, since the server is one that Adspirer provides. The plugin packages skills, slash commands such as `/setup` and `/status`, and an agent named `adspirer-search-advertising-agent` around that connection.